**Setting up to practice prompt rollbacks**

Sam teaches an internal workshop and wants attendees to try creating, scoring and reverting an agent's prompt on their own laptops. He needs a setup list to send round beforehand.

The Claude Cookbook tutorial on Claude Managed Agents prompt versioning and rollback (published April 7, 2026) covers this exercise with the Python SDK. It requires Python 3.11+, `anthropic>=2.0.0`, an Anthropic API key set as `ANTHROPIC_API_KEY` in the environment or a `.env` file, and its `example_data/prompt_versioning_and_rollback/support_tickets.jsonl` fixture. In a notebook:

```python
%pip install -q "anthropic>=2.0.0" python-dotenv

import os
from anthropic import Anthropic
from dotenv import load_dotenv

load_dotenv()
MODEL = os.environ.get("COOKBOOK_MODEL", "claude-sonnet-5-5")
client = Anthropic()
```

The model defaults to `claude-sonnet-5-5` unless the `COOKBOOK_MODEL` environment variable is set. The tutorial's setup code also raises a `RuntimeError` when `ANTHROPIC_API_KEY` is missing.